**Listing environments with a gcloud access token**

An access token from gcloud's application-default credentials authorizes this request for a page of environments:

```bash
curl https://claude.googleapis.com/v1/projects/$ANTHROPIC_GOOGLE_CLOUD_PROJECT/locations/global/workspaces/$ANTHROPIC_GOOGLE_CLOUD_WORKSPACE_ID/invoke/v1/environments \
    -H 'anthropic-version: 2026-10-21' \
    -H 'anthropic-beta: managed-agents-2026-04-01' \
    -H "Authorization: Bearer $(gcloud auth application-default print-access-token)"
```

The project and workspace are part of the path here, filled from `$ANTHROPIC_GOOGLE_CLOUD_PROJECT` and `$ANTHROPIC_GOOGLE_CLOUD_WORKSPACE_ID`. Two more headers give the API version `2026-10-21` and the beta `managed-agents-2026-04-01`. This is how the beta List Environments method of the Claude API is called on Google Cloud (Anthropic managed).